**Protecting gitignored and in-progress files in Claude Code worktrees**

Gitignored files and unfinished work inside a worktree were at risk when Claude Code could not remove that worktree with `git worktree remove`, because `rm -rf` ran as a fallback. To prevent that loss, version 2.1.143, released on May 15, 2026, stopped using the fallback during worktree cleanup when the git command failed.